Availability of the tool search tool, the feature that lets Claude find and load tools on demand, covers every model through the Messages API. The supported platforms are the Claude API, Amazon Bedrock, Claude Platform on AWS, Claude Models on Google Cloud (Anthropic managed and Google managed) and Microsoft Foundry. Two exceptions apply. Managed Agents does not offer it, and on Amazon Bedrock (`bedrock-runtime`) it works through the InvokeModel API but not the Converse API.